Brand and content governance, a dimension of the AI readiness matrix in Anthropic's Enterprise AI Transformation Guide for Retail, is rated from 1 to 6. The lowest level (1-2) is a retailer with no style guides and an inconsistent voice. In the middle level (3-4), guidelines exist and review processes are manual. The highest level (5-6) combines automated brand compliance with AI trained on the brand's voice.